**Porting a client to Claude Platform on AWS. It logs in with OAuth today. Keep that code or rip it out?**

Replace it. OAuth authentication is not currently supported on Claude Platform on AWS, the Anthropic-operated Claude API that you reach through your AWS account. AWS supplies the authentication layer, and it gives you two options: SigV4, where each request is signed with AWS credentials, or an API key.

If you choose SigV4, sign with the service name `aws-external-anthropic` and the same region that appears in your endpoint URL. A mismatch in either value produces a generic signature-rejection error with no specific diagnostic. With either method, inference and resource requests, such as Messages API calls, also need the `anthropic-workspace-id` header.